Over 2.3 million collective work hours saved by legal teams in the first 180 days is the total that Anthropic reports in its case study on the South Korean company Law&Company. For lawyers, the reported saving was 25 minutes per hour of work, an efficiency increase of 1.7x. The tool credited with these results is SuperLawyer, the AI legal assistant that Law&Company powers with Claude.